**Q: Our Owner enabled cloud sessions after the unified HIPAA configuration went in. I ran `claude --cloud` in my project folder and it refuses to upload the repo. Is it broken?**

It is behaving as intended: uploading a local repository is off under the unified HIPAA configuration, and turning on cloud sessions doesn't change that. Start the Claude Code cloud session from GitHub instead:

1. Connect GitHub if you haven't already. An Owner must have GitHub turned on for this, since applying the configuration turns the built-in integration off at **Organization settings > Connectors**.
2. Have the Claude GitHub App installed on the repository.
3. Push your branch.

GitHub can open an outbound path from cloud sessions, and your organization's Business Associate Agreement (BAA) doesn't cover data that leaves through it.